Anthropic's Privacy Policy, Data Processing Addendum, and Help Center articles together cover both situations in which the company handles personal data. In one situation, the personal data comes to Anthropic directly from consumers. In the other, Anthropic acts as a processor for its customers, handling personal data on their behalf. Anthropic refers to these materials as a group when explaining its approach to GDPR or related issues.